At a conference, attendees paste a speaker's bio into a networking app, and Claude returns name and details as JSON for a `Person` class. The PHP backend streams the response, assembles it, calls `parsedOutput()` and gets `null`, even though the JSON is sitting in the reply.

This is expected in the Anthropic PHP SDK. `MessageAccumulator` builds the complete message from stream events, but `parsedOutput()` is `null` on a message built that way. When the target is a `StructuredOutputModel`, the SDK type that `Person` is here, the object is created from the message's text block: decode its text to an array and pass that to `fromArray`.

```php
$message = $accumulator->message();

// $block is the text block of $message
$person = Person::fromArray(json_decode($block->text, true));
```

Checking `$accumulator->isComplete()` before `message()` catches a stream that ended early, before any decoding is attempted.